Devon's team published their design tool's link to Claude a month ago. A few users say it feels slow, and his manager wants to know whether anyone is adopting it and in which Claude product.

Anthropic shipped a feature for these questions in 2026: observability for developers building connectors. It gives published connectors in Claude's connectors directory, the listing of Model Context Protocol (MCP) servers, a dashboard showing how they perform across Claude product surfaces.

Developers can use the dashboard in three ways. They can track adoption, which answers the manager's first question. They can diagnose errors and latency, which addresses the slowness reports. They can break down usage by product, which shows where people use the connector. The dashboard is for connectors published in the directory, a condition that Devon's connector meets.